On Monday morning, a support engineer at an accounting software firm finds that one of the team's Managed Agents deployments has stopped. Did a teammate halt it on purpose, or did something break? Nobody in the chat remembers.

The beta Deployments API in the Claude API records the answer in `BetaManagedAgentsDeploymentPausedReason`, which says why a deployment is paused. It is non-null exactly when `status` is `paused`, so a paused deployment always carries a reason and an active one never does. The reason takes one of two forms:

```
BetaManagedAgentsManualDeploymentPausedReason
BetaManagedAgentsErrorDeploymentPausedReason
```

The engineer fetches the deployment with `GET /v1/deployments/{deployment_id}` and checks which form it is. The manual variant points to a manual pause, while the error variant points to a pause caused by an error.